**Q: Y-axis ticks as $1.5M, not 1500000. How?**

Anthropic's Data Analyst plugin (anthropics/knowledge-work-plugins) has a data-visualization skill that does this with its own helper, `format_number`, which shortens numbers for chart labels. It wraps the helper in a lambda, hands that to matplotlib's `FuncFormatter`, and sets the result as the major formatter of the y-axis. The lambda takes two arguments, `x` and `p`, and formats `x` with the `'currency'` type, so 1500000 prints as `$1.5M`. The helper below is trimmed to its currency branch; the full version also has `'percent'` and `'number'` types.

```python
import matplotlib.ticker as mticker

def format_number(val, format_type='number'):
    """Format numbers for chart labels."""
    if format_type == 'currency':
        if abs(val) >= 1e9:
            return f'${val/1e9:.1f}B'
        elif abs(val) >= 1e6:
            return f'${val/1e6:.1f}M'
        elif abs(val) >= 1e3:
            return f'${val/1e3:.1f}K'
        else:
            return f'${val:,.0f}'
    return str(val)

ax.yaxis.set_major_formatter(mticker.FuncFormatter(lambda x, p: format_number(x, 'currency')))
```